**Briefing: what the Todoist plugin for Claude covers beyond tasks**

The Claude marketplace listing for Todoist names 24 tools, the individual operations that the plugin offers. Their subjects are tasks, projects, sections, comments, activity, collaborators, assignments and workspaces in Todoist. Five tools are named for tasks, and this briefing sorts the remaining 19.

*Projects (six tools).* This is the largest group tied to one kind of Todoist object. It consists of `add-projects`, `find-projects`, `update-projects`, `project-management`, `project-move` and `find-project-collaborators`.

*Comments (three tools).* For comments the plugin has `add-comments`, `find-comments` and `update-comments`.

*Sections (two tools).* The section pair is `add-sections` and `find-sections`.

*Everything else (eight tools).* Four of these do not name a particular kind of Todoist object: `search`, `fetch`, `fetch-object` and `delete-object`. Three more each name one subject, with `find-activity` for activity, `list-workspaces` for workspaces and `manage-assignments` for assignments. The last is `get-overview`.

The counts add up as follows: six project tools, three comment tools, two section tools and eight others make 19, and the five task tools bring the Todoist plugin's total to 24.